An access request form at a ferry-timetable company asks one question: which roles does this person need? The engineer filling it in will build a Google Cloud bucket for Claude safety data, isn't the project's owner, and has typed only "storage admin."

That entry covers a quarter of the requirement. Customer-owned storage in Enterprise Frontier Safeguards (beta) keeps a workspace's Sealed Safety Data in the company's own Google Cloud Storage bucket, and setting it up takes either Project Owner or every one of these roles on the project:

- `roles/storage.admin`
- `roles/cloudkms.admin`
- `roles/iam.roleAdmin`
- `roles/serviceusage.serviceUsageAdmin`

He lists all four on the form. Changing organization policies is a separate matter that needs `roles/orgpolicy.policyAdmin` on the Google Cloud organization, which Project Owner doesn't include either.